**Interactive connector apps and access to the connected service**

An interactive connector's app, which Claude displays inside a conversation, can act in the connected service only within what you allowed when you connected the connector. The access granted at connection time is the boundary. Inside that boundary, the app can use its own connector's tools without a prompt, such as when you select something in it, and the change can happen in the service immediately. Check what a button does before selecting it.